# Test plan for an async tool outbox in Python

An agent on the Claude Messages API (`claude-opus-5-6`) answers slow tool calls with `status: "running"` and delivers late results, meaning later `tool_result` blocks for the same call. Its outbox queues job output between requests. This is the function under test, for text outputs:

```python
def build_late_result(tool_use_id, outputs):
    # outputs: (text, status) pairs, oldest first
    return {
        "type": "tool_result",
        "tool_use_id": tool_use_id,
        "content": "\n".join(text for text, _ in outputs),
        "status": outputs[-1][1],
    }
```

**Test 1: three outputs, one block.** Queue two `running` outputs and one `completed` output for `toolu_01`. Expect a single block, since a message carries one result per call. The texts are separated by line breaks, and the `status` is `completed`, taken from the newest output.

**Test 2: the first running result stands alone.** Let output arrive before the call's first running result has been sent. Expect the outbox not to join them.

**Test 3: output during a request.** Finish the job while a request is in flight. Expect the outbox to retain the result and release it in the message that follows that request's response.

**Test 4: no back-to-back results.** After sending one result for `toolu_01`, queue another before Claude has responded. Expect no new `user` message. Two results for a call require a response from Claude between them, and an extra `user` message doesn't count, because the API merges it with the one before.

**Test 5: silence after the end.** Send the final result, then emit a stray log line from the job. Expect the line to be dropped and no further block for `toolu_01` to be built.